# Claude Fable 5.2 at a Glance

Claude Fable 5.2 (`claude-fable-5-2`) is Anthropic's model for demanding reasoning and long-horizon agentic work. It is not the suggested first pick for most workloads: that is Claude Opus 5.6. Fable 5.2 becomes the choice when the task is of that demanding kind, or when evals on Opus 5.6 still miss the target after effort has been raised. An organization that uses zero data retention should check the data retention requirements before adopting either model.

**Thinking.** Fable 5.2 uses adaptive thinking, where the model decides how much to think and the effort parameter steers that decision. It is always on, as it is for Claude Opus 5.6 and Claude Sonnet 5.6. Manual extended thinking (`thinking.type` "enabled" plus `budget_tokens`) is deprecated on Claude Opus 4.6 and Sonnet 4.6, and later models do not accept it.

**Effort.** On the Claude API, Fable 5.2 alone among the four latest models defaults to `high`. Opus 5.6, Sonnet 5.6 and Claude Haiku 5.5 default to `medium`. Any other level has to be set explicitly.

**Cache reads.** A prompt cache read costs 2.5% of base input on Fable 5.2 and Fable 5.1. That rate does not transfer: Opus 5.6, Opus 5.5, Sonnet 5.6 and Sonnet 5.5 charge 5%, and Haiku 5.5 charges the standard 10%.

**Knowledge.** The reliable knowledge cutoff, the date through which knowledge is most extensive and reliable, is June 2026, matching Haiku 5.5. Opus 5.6 and Sonnet 5.6 reach October 2026. Each model's training data cutoff, the broader data range, is the same month.

**Retirement.** On platforms that Anthropic operates, Fable 5.2 retires no sooner than November 9, 2027, between Haiku 5.5 (October 7, 2027) and Opus 5.6 and Sonnet 5.6 (December 21, 2027). Partner-operated platforms choose their own dates.